The `state` of your sign-in request, the one your connector's authorization server sends to `auth.claude.com` in sign-up with Claude (beta), is the random value under which you saved Claude's request. Your `nonce` and code verifier are stored under the same value. For the redirect URI, send the one that points to your authorization server. Claude's request is a separate request, and none of its values may be reused in yours.